# How to handle departing staff who used Claude for Government Web

This procedure is for administrators at an agency that has moved from the retired Claude for Government Web app to Claude Desktop connected to Claude for Government.

**Why timing matters.** Anthropic still stores web app conversations, projects, and files so that users can import them. An administrator, however, cannot export those conversations on anyone's behalf. The import is run by each user, for that user's own data, after signing in with a work account. People should therefore import before they leave the agency.

**Steps**

1. Ask each departing person whether they used the web app and whether they have already run the Claude for Government Web import.
2. Make sure that the person has an up-to-date Claude Desktop and can get in by choosing **Sign in with your organization**.
3. Have the person run the import themselves before their last day. Imported material lives where other Claude Desktop work does: conversations, projects, and files are stored on each user's device.
4. To prompt everyone ahead of time, turn on the **Show the Claude for Government Web import banner** switch on the **Config** page of the admin portal. The portal opens in a browser at your Claude for Government address followed by `/gateway`.
5. If the person belongs to an organization that you added and Claude Desktop doesn't offer the import, ask your Anthropic representative to enable it, since it is not always enabled in new organizations.

**If something goes wrong.** Administrators have two ways to report a problem with Claude for Government: they can contact their Anthropic representative, or they can use the **Support** link in the footer of the admin portal.